The saas-msa-review skill in the commercial-legal plugin of Anthropic's claude-for-legal repository examines the scope and durability of any AI training opt-out in a SaaS contract. Claude asks whether the opt-out covers all AI uses or only some, whether it survives renewals and TOS (terms of service) updates, and whether it is per-user or per-org. The skill notes that many vendors default to training and bury the opt-out in an admin console, so Claude checks whether the contract makes the default explicit.